# How Security Guidance reviews Claude's code in Claude Tag

Claude Tag lets Claude work in a team's Slack channels, and some of that work involves writing code in a repository. A plugin in Claude Tag is a packaged set of skills: reusable instructions for using a particular tool or following a particular process. **Security Guidance** is a plugin that Anthropic provides, and its purpose is to have Claude review the code that Claude itself writes. The vulnerabilities it looks for include injection, cross-site scripting, and hardcoded secrets.

In a channel where the plugin is on, it acts at two stages.

**While files are being edited.** Claude receives warnings about risky patterns as it makes its edits.

**At three checkpoints.** The plugin examines the code changes in the session's repository each time one of these events happens:

1. Claude commits.
2. Claude pushes.
3. Claude finishes a reply.

The third checkpoint means that a review does not depend on a commit or a push. The end of a reply is enough to trigger one.

After a review, Claude handles the findings in one of two ways: it addresses them, or it reports them in the Slack thread, where the people following the work can read them. Suppose a teammate asks Claude to add a database query and the review flags an injection risk. Claude either deals with the flagged code or describes the finding in the thread.

Security Guidance is advisory. It points out problems and proposes fixes, but it does not stop a commit or a push from going through. It is also off by default, so none of this happens in a channel until the plugin has been added there.